Platform support for retrying a refused Claude request on another model covers seven options, each marked stable. They are the Claude API, Amazon Bedrock, Amazon Bedrock (bedrock-runtime), Claude Platform on AWS, Claude Models on Google Cloud (Anthropic managed), Claude Models on Google Cloud (Google managed) and Microsoft Foundry. The technique consists of detecting `stop_reason: "refusal"` in application code and sending the request to a second model.